**I've been reading up on older releases. Am I right that Claude Code's lean system prompt didn't become the default for every model in 2.1.154?**

You're right. Claude Code 2.1.154 made the lean system prompt the default for all models except Haiku, Sonnet, and Opus 4.7 and earlier, so those models were left out of the change. The notes for that version list another adjustment to how sessions run. According to the 2.1.154 changelog, Claude now reserved the multiple-choice question prompt for decisions it genuinely cannot make itself, and no longer asked when it already had enough context to proceed.